**Claude's minimum age and the role of app stores**

Anthropic sets an age floor for Claude accounts: every user must be at least 18 years old, both to create an account and to use one. In the Claude mobile app, this rule can appear as the minimum age requirement access restriction, a message that stops a person from going further.

The restriction covers two moments. A newcomer can be prevented from creating a Claude account, and a person who already has an account can be prevented from signing in to it from the mobile app.

The age behind the message comes from the app store on the device, meaning the App Store or the Play Store. When the Claude mobile app displays the message, that store has identified the user as under 18, based on the user's account information.

App stores pass this information along for a legal reason. In certain US states, new laws require app stores to verify the ages of their users and to share that information with app developers. Claude takes the age information shared in this way and uses it to enforce its minimum age of 18.

Two limits apply to this app-store verification requirement. It holds in certain US states, and it is being rolled out in stages across different states, not everywhere at once. The age rule itself is broader: the requirement to be at least 18 applies to all Claude users.